An agent that reviews solar-panel installation plans calls Claude through Claude Platform on AWS. When a review takes too long, its developer sees only the total time and cannot tell which model run or API-side tool was slow. He would like the answer in an Amazon tool.

Amazon CloudWatch Omni is a partner platform for Claude's OpenTelemetry traces, meant to build, observe, evaluate and optimize agents. A trace is the complete record of a request, and its spans are the individual steps.

API tracing suits this case because it captures each model run within a request and the server tools that the API executes, which SDK tracing alone does not. It works on the Claude API, Claude Platform on AWS and Claude Models on Google Cloud (Anthropic managed). With Admin permission, he adds CloudWatch Omni as a destination in the Claude Console or through the Admin API.